**A stock-count assistant that must always call its tool**

Warehouse staff dictate shelf counts to an assistant that forces Claude to call a logging tool on every turn. Walking between aisles often takes ten minutes, and the developer's background refreshes are all refused.

The refreshes are keep-alive requests, replays with `max_tokens: 0` that renew Claude's 5-minute prompt cache. The Messages API rejects a `max_tokens: 0` request that sets a forced tool choice, structured outputs, or `thinking.type: "enabled"`. The stock-count assistant hits the first case, so it should buy the 1-hour cache duration instead, which costs 2x the input price to write rather than 1.25x.

One thinking setup is unaffected: the default adaptive thinking on Claude Fable 5.1 and Claude Fable 5.2 does not trigger the rejection. On those models the forced tool choice would still block the refresh.